**Q: I want to run marketplace validation in CI across many repos. How fast can I call it, and do the zip checks have their own quota?**

Plan for 10 requests per minute per organization. That is the limit on the Validate Plugin Marketplace Repository endpoint (`POST /v1/organizations/plugin_marketplaces/validate_repository`), and the Validate Plugin Marketplace Archive endpoint, which checks a `.zip`, draws on the same 10. Six repository checks and four archive checks in one minute use it up.

A second limit applies as well: every validation request also counts toward the 300 per minute shared by Plugins API `GET` requests. The Plugins API is available only to Claude Enterprise organizations, excluding those with HIPAA readiness enabled.